`build-zoom-rest-api-app`, the Zoom REST API reference skill in the partner-built Zoom plugin for Claude, declares a list of trigger phrases under the `triggers` key of its front matter. Some are API terms and others are error messages. An excerpt of the list:

```yaml
triggers:
  - "rest api"
  - "api create meeting"
  - "/v2/meetings"
  - "zoom api"
  - "recordings api"
  - "server-to-server oauth"
  - "account_credentials"
  - "invalid access token"
  - "does not contain scopes"
  - "access token is expired"
  - "webhook verification"
  - "crc"
  - "download_url"
```

Three entries here, "invalid access token", "does not contain scopes" and "access token is expired", are the error messages.